"Building with the Claude 5.5 Family," Anthropic's on-demand webinar, presents three ways to lower cost per task. The first is effort levels, since a model can be run at lower or higher effort. The second is prompt caching. The third is orchestration, an arrangement that divides the work between two models: Claude Opus 5.5 plans and Claude Sonnet 5.5 executes. Anthropic's Applied AI team shows these techniques in practice.